**Archiving a Workspace on Claude Platform on AWS**

*We run on Claude Platform on AWS. Do I reuse the api.anthropic.com URL and bearer key to archive a Workspace?*

On Claude Platform on AWS, the Archive Workspace request goes to a regional AWS host and is signed with AWS SigV4 (AWS's request-signing scheme) using your AWS credentials:

```bash
curl https://aws-external-anthropic.$AWS_REGION.api.aws/v1/organizations/workspaces/$WORKSPACE_ID/archive \
    -X POST \
    -H 'anthropic-version: 2026-10-21' \
    --aws-sigv4 "aws:amz:$AWS_REGION:aws-external-anthropic" \
    --user "$AWS_ACCESS_KEY_ID:$AWS_SECRET_ACCESS_KEY" \
    -H "x-amz-security-token: $AWS_SESSION_TOKEN" \
    -H "anthropic-workspace-id: $ANTHROPIC_AWS_WORKSPACE_ID"
```

The `--aws-sigv4` and `--user` options handle the signature. Two extra headers accompany it: `x-amz-security-token` for the session token and `anthropic-workspace-id` for `$ANTHROPIC_AWS_WORKSPACE_ID`. The Workspace being archived is the one named by `$WORKSPACE_ID` in the path.